Holding back a revocation doesn't excuse a Claude Enterprise MCP tunnel from the compromise response. The Owner skips revoking certificates only when an extra certificate authority (CA) is involved through a case such as a failed replacement or a return to the old CA, a running proxy might still serve it, and nobody recorded its fingerprint. Otherwise the Owner revokes the item. Both paths end in responding to a compromised tunnel, which is what finding an unknown certificate or token requires.